An equity analyst's custom Claude instructions work whenever she asks for them by name, but she cannot say whether they work for a casually worded request or in an intern's hands. For deeper validation of a skill, the custom instructions in a SKILL.md file, Anthropic's November 19, 2025 guide to creating Skills suggests two kinds of tests.

Triggering tests check activation. She tries an explicit request ("use the financial datapack skill to analyze this company") and a natural one ("help me understand this company's financials"), then confirms the skill stays inactive when irrelevant by sending similar but distinct requests.

Functional tests cover three things: output consistency (whether multiple runs with similar inputs give comparable results), usability (whether someone unfamiliar with the domain can use it successfully) and documentation accuracy (whether the examples match actual behavior).